**Sandbox figures from the wrong Airwallex connector**

Every figure is sandbox data when a business owner has mistakenly connected airwallex-developer, the Airwallex connector that offers a sandbox plus docs. The intended connector is airwallex, which serves the production account through `mcp.airwallex.com/mcp` and is the one that Anthropic's small-business plugin declares. On finding the developer connector connected by mistake, Claude is to report it and halt, as directed by the plugin's invoice-chase skill.